**Q: A colleague told me dynamic workflows in Claude Managed Agents are only turned on for certain teams. Should we assume we don't have them?**

That belief is mistaken. Dynamic workflows, the Claude Managed Agents feature that lets an agent run many agents in phases as a background workflow run, are on for every team, yours included.

Availability for your team is separate from setup on a given agent. To use the feature, configure the agent with the `multiagent` setting below:

```
multiagent: {type: "multiagent_20261001", workflows: {type: "enabled"}}
```

The setup also includes a line in the agent's system prompt that says when to start a run. If you have a job covering hundreds of documents or many sources, you can plan around this feature.